A travel agency's booking assistant draws on three in-house servers, each with a tool described only as "search". Asked about hotels, the assistant sometimes queries the flight server.

The servers are attached through the MCP connector, the beta Messages API feature that connects Claude to remote Model Context Protocol (MCP) servers. When many tools are on offer, the choice among them rests on tool names and descriptions. Three near-identical labels give little to tell them apart.

The fix belongs in the tool definitions: clear, specific descriptions improve selection accuracy. The hotel tool could be listed like this, with equally precise text for flights and car hire:

```json
{
  "name": "search_hotels",
  "description": "Finds available hotel rooms by city and check-in date. Does not cover flights."
}
```

The name and description above are the agency's own invention, since the server decides how its tools are listed.